**I assumed the Errors tab would catch any plugin problem. It's empty, so can I rule out an empty commands directory?**

No. One Claude Code warning, `No commands found in plugin <name> custom directory`, never reaches the **Errors** tab, and nothing is shown in the session either. It's written only to the debug log when the plugin loads. Start Claude Code with debugging on:

```shell
claude --debug
```

Then open `~/.claude/debug/<session-id>.txt` and search for the warning. If it's there, the `commands` path in the plugin's manifest exists but has no `.md` files and no subdirectory with a `SKILL.md`. Add the command files, or take the path out of the manifest.